**Code review: a report generator built on async tools**

The pull request adds a Python service that uses async tools in the Claude Messages API. Its tool calls can keep running across turns, and Claude can call the wait tool to wait for them. The description proposes the SDK tool runner for the loop, batch processing for nightly jobs, forced tool use on the first turn, and structured outputs for the final report. The completion logic uses the service's own helpers:

```python
report = parse_json(response)
save_final_report(report)
```

**1. Remove the tool runner.** The SDK tool runner isn't available with async tools. The loop has to call the Messages API directly.

**2. Take these jobs out of the batch.** Batch processing isn't available either. A batch request that contains the wait tool or `status` ends with an `errored` result.

**3. Handle a forced wait call.** Forcing tool use is fine as long as the model and the thinking setting allow it. A forced choice can land on the wait tool, though, so the first-turn handler can't assume that one of the service's own tools was picked.

**4. Don't save the first JSON as final.** Structured outputs are supported, but Claude can end its turn with a call still running. The JSON returned at that moment may not be the last answer. Either add a schema field that says whether the work has finished, or consult the service's own record of running calls:

```python
report = parse_json(response)
if not running_calls:  # tracked by this service
    save_final_report(report)
```